# Troubleshooting: the proxy can't add credentials to Claude Code's API requests

**Symptom.** You followed the recommended proxy pattern, in which a proxy outside the agent's security boundary takes credential-free requests, adds the credentials and forwards them. Claude Code (or your Agent SDK application) reaches the proxy, but the proxy can't read or change the requests.

**Check which variables are set.** This configuration is the system-wide method:

```bash
export HTTP_PROXY="http://localhost:8080"
export HTTPS_PROXY="http://localhost:8080"
```

**Cause.** With these variables, Claude Code and the Agent SDK route HTTP traffic through the proxy, but HTTPS passes as an encrypted CONNECT tunnel. Without TLS interception the proxy can neither see nor modify the contents, so it has nowhere to insert a credential.

**Fix for Claude API sampling requests.** Point the base URL at the proxy:

```bash
export ANTHROPIC_BASE_URL="http://localhost:8080"
```

Sampling requests now go to your proxy instead of directly to the Claude API. They arrive as plaintext HTTP, so the proxy can inspect them, inject credentials and forward them to the real API. The setting is simple, but it covers sampling API requests only.

**Fix for other HTTPS services.** Modifying that traffic through `HTTPS_PROXY` takes a TLS-terminating proxy, with its CA certificate installed in the agent's trust store. mitmproxy is a TLS-terminating proxy for inspecting and modifying HTTPS traffic.

**If the proxy itself lacks a needed feature.** You can build your own or pick an existing one. Envoy Proxy is production-grade and adds auth headers through its `credential_injector` filter. LiteLLM is an LLM gateway with credential injection and rate limiting. Squid is a caching proxy with access control lists.